Placing a server on a private network, behind a VPN, or behind a blocking firewall keeps chat in the Claude app from connecting to it. The reason is the origin of the connection: it starts in Anthropic's cloud rather than on the person's computer. For chat to work with a remote MCP (Model Context Protocol) server, the server needs public internet access on the standard HTTPS port, 443.